Automated alert triage at the capability of a junior or mid-level analyst is one of the Claude-powered functions that an Anthropic case study attributes to a cloud security monitoring platform. The platform also detects novel patterns across enterprise data, runs detection-as-code feedback loops, recommends refinements to security rules, and lets teams analyze and correlate alerts interactively. All five functions belong to Panther, which runs Claude in Amazon Bedrock.